`absent-is-not-zero.md`, a file shared across Anthropic's Claude for Manufacturing plugin, covers the case where the declared time configuration and the observed data disagree. It tells the plugin's skills to report the disagreement, and adds the instruction "Do not pick." The file's reason is that a real clock skew, a system clock that is out of step, is a finding worth surfacing to the plant's IT.